To improve a draft prompt for Claude, a developer can write more clearly, add examples, structure the prompt with XML, assign a role, make use of thinking, or chain prompts together. These methods go by the names clarity, examples, XML structuring, role prompting, thinking, and prompt chaining, and all six are among Claude's prompting techniques.